**Putting away one subagent's stream**

Wedding planners use an app whose session assigns venue, catering and music to separate subagents. Once a couple signs with a caterer, the developer marks that subagent "done" with a flag in her own database. She would prefer the platform to record this for that one line of work, without targeting the entire session.

Claude Managed Agents, which is in beta, has an archive operation at that level. Each subagent in a multiagent session has a session thread, meaning its own event stream, and ArchiveThread archives one of them:

```http
POST /v1/sessions/{session_id}/threads/{thread_id}/archive
anthropic-beta: managed-agents-2026-04-01
```

The path needs both IDs, and the request also carries `anthropic-version` and an API key. It is separate from `POST /v1/sessions/{session_id}/archive`, which archives a session. From Python or TypeScript, the call is `client.beta.sessions.threads.archive`, and the SDK supplies the beta header.